**What the `Edit|Write` matcher misses in Claude Code**

An `Edit|Write` hook matcher catches only those two tools, but Claude can also create or modify files by running shell commands, and such changes slip past it. Claude Code offers two remedies for a hook that must see every file change, as in compliance scanning or audit logging. A `Stop` hook can scan the working tree once per turn. For coverage on each call instead, also match `Bash|PowerShell`, because `Bash` alone is not enough, and have the script list modified and untracked files:

```bash
git status --porcelain
```